At a branch office behind a strict corporate proxy, a developer is signed in to the right Claude Enterprise organization, yet Claude Code's `/status` doesn't show `HIPAA`. Colleagues at headquarters see it, so the network engineer suspects the proxy.

Claude Code learns that the HIPAA configuration is on from an organization policy that it fetches from `api.anthropic.com`. When that fetch is blocked, the `Organization policy` line in `/status` gives the cause. The engineer can read the same line outside a session:

```bash
claude doctor
```

There the line says where Claude Code loaded the policy from, or why the policy didn't load. To fix a blocked fetch, allow `api.anthropic.com` through the proxy, as a whole host over HTTPS on port 443, and then restart Claude Code.